### I've clicked through all of Claude Console. Where is the Compliance Access Key option?

It isn't in Claude Console. The two key types that call Anthropic's Compliance API come from different products, and different roles create them.

A Compliance Access Key, which gives full Compliance API access, is created in claude.ai by the primary owner or an organization owner. A Console Admin API key, used for Activity Feed access, is created in Claude Console by an organization admin.

So if you're looking for the full-access key, go to claude.ai, or ask your primary owner or an organization owner to create it there. One limit applies: a standalone Claude Console organization, which has no parent organization, can't create a Compliance Access Key at all.